To avoid breaking user workflows, a Claude Code hook should always be tested before it is deployed, with separate test inputs for safe operations, dangerous operations and edge cases. For debugging a hook's behavior, the recommended aid is verbose mode (`-v`) of `test-hook.sh`. Security and best-practice issues are found by reading the output of the linter, `hook-linter.sh`, and any change to `hooks.json` calls for validating the file. These recommendations are the tips in the plugin-dev hook-development scripts README in anthropics/claude-plugins-official.